"Where's my order?" and "Can I send this back?" fill the inbox of an online denim label. The developer pasted the returns page into a chatbot prompt months ago, and the text has since gone stale.

The shopping agent in Claude for commerce, an open-source reference blueprint, replaces the pasted copy with a connection to the label's systems. The developer implements a single backend interface over six services: catalog, cart, preferences, order, policy, and fulfillment. The agent lives inside the app and reaches the business through that interface.

Once it is in place, questions about orders, delivery, returns, and policies are answered from the label's own order and policy systems, and store terms are stated only from tool results in the conversation. The interface includes no method that places an order or moves money.